Ingrid writes operational procedures for an infrastructure team, and her main worry about AI assistants is order. She has seen tired humans jump from step two to step six, and she wants to learn what keeps an agent going through a checklist in sequence.

The SRE / Incident Response Agent breakout in Anthropic's agent-sdk-workshop repository suggests an experiment on this question. The breakout lets participants change the agent's component selection, and one component is `procedure_runner`. The experiment is to remove `procedure_runner` and see whether the agent still walks through runbook steps systematically or skips around. A runbook is a written response procedure, and RB-001 is the one matching the mock checkout incident.

Ingrid can send the test prompt "Is there a runbook for this? Walk me through it." with the component and again without it, then compare the order of steps.